Filenames such as `transactional-nonprofit.md` and `immigration-removal-defense.md` show how a practice-area guide is named when a clinic supervisor supplies a short name of their own: lowercase, with hyphens. The short name is requested when the supervisor answers "Other" rather than Immigration, Housing, Family, Transactional, Criminal defense or Consumer. That choice of clinic is step 2 of the `/legal-clinic:build-guide` skill in Anthropic's legal-clinic plugin.